A team on Claude Platform on AWS that attaches a customer-managed key to a workspace also starts getting records of Anthropic personnel viewing that workspace's data, with no separate step to enable them. Enabling Enterprise Frontier Safeguards for the workspace starts the same records. Activation happens workspace by workspace, and the team has no option to disable the recording. These records come from Access Transparency, which delivers them through the Compliance API Activity Feed.